Anthropic's article "Building multi-agent systems: When and how to use them" (January 23, 2026) identifies three situations in which multiple agents consistently outperform a single agent. The first is when context pollution, meaning irrelevant information carried over from another subtask, degrades performance. The second is when tasks can run in parallel. The third is when specialization improves tool selection or task focus. Anthropic drew the list from building such systems and from working with teams deploying them in production, and says that elsewhere coordination costs typically exceed the benefits.